A user may try to start expansion planning for a country that already has a tracker, the YAML file in which Anthropic's employment-legal plugin (claude-for-legal repository) records a country's expansion project. In that case Claude is told to point out the existing tracker and offer two choices. The user can update it with this command:

```
/employment-legal:expansion-update [country]
```

Alternatively, the user can confirm that they want to start over. This check is one of the instructions in the `expansion-kickoff` skill.